In the Python SDK for the Claude API, `input_examples` is written inside the tool's dictionary in the `tools` list and supplies example inputs for that tool. This request to Claude Opus 5.6 gives `get_weather` three examples. The last one omits `unit`, which is valid because `required` lists only `location`.

```python
client = anthropic.Anthropic()

response = client.messages.create(
    model="claude-opus-5-6",
    max_tokens=1024,
    tools=[
        {
            "name": "get_weather",
            "description": "Get the current weather in a given location",
            "input_schema": {
                "type": "object",
                "properties": {
                    "location": {
                        "type": "string",
                        "description": "The city and state, e.g. San Francisco, CA",
                    },
                    "unit": {
                        "type": "string",
                        "enum": ["celsius", "fahrenheit"],
                        "description": "The unit of temperature",
                    },
                },
                "required": ["location"],
            },
            "input_examples": [
                {"location": "San Francisco, CA", "unit": "fahrenheit"},
                {"location": "Tokyo, Japan", "unit": "celsius"},
                {"location": "New York, NY"},
            ],
        }
    ],
    messages=[{"role": "user", "content": "What's the weather like in San Francisco?"}],
)
```